Gwen manages IT for a small publishing house and has just created a new help channel. It has almost no history yet. She wonders whether she must brief the assistant again for each request, and whether it will know that she is the person to escalate to.

With Claude Tag, the job is assigned by one message, sent once in the IT help channel, with the knowledge base and ticket queue connected and proactive replies on. From then on, Claude answers each new request in its thread, asks for anything missing, and passes what it cannot resolve to the owner. One condition applies to Gwen directly: if the channel's history does not show who the owner is or where the policies are kept, both belong in that message. She therefore names herself as owner and states where the IT policies are kept.